Sofia is the Owner of the Claude organization at a web hosting company. Her Slack workspace already holds about thirty public channels whose names begin with `incident-`, several of them still active. She wants Claude in those existing channels as well as in future ones.

Claude Tag on-call, available on the Team and Enterprise plans for incident response in Slack, handles part of this through a channel-name prefix, which has Claude join public channels created with or renamed to a matching name. When an Owner adds the prefix at `claude.ai/oncall`, Claude also joins up to 20 matching public channels that already exist.

With thirty channels, some will be left out. In each matching channel Claude didn't join, Sofia types `/invite @Claude` in Slack. The prefix never adds Claude to private channels or to channels shared with another organization.